**I've only been checking whether Claude's legal summaries get the facts right. Is accuracy the whole picture?**

Factual correctness is only one of six criteria worth considering when you assess how well Claude performs legal summarization. The full set:

- Factual correctness
- Legal precision
- Conciseness
- Consistency
- Readability
- Bias and fairness

A summary can represent the facts accurately and still run too long, differ in structure from the other summaries in a batch, confuse a reader who is not a legal expert or depict one side's position unfairly. These six are suggestions to consider, since summary evaluation often lacks objective metrics and readers value different things.